# Worked Example: Counting Input in a 40-Turn Claude API Agent Task

Take an agent built on the Claude API that needs 40 turns to finish a job. Each request carries the full conversation so far: the system prompt, the tool definitions and all earlier turns. The first turn is therefore transmitted 40 times, the second 39 times, and the last only once.

To see the shape of the bill, assume for illustration that every turn adds the same amount of content, and call that amount one unit. Request number k then carries k units. This Python snippet does the arithmetic:

```python
def units_sent(turns):
    return sum(range(1, turns + 1))

print(units_sent(10))  # 55
print(units_sent(20))  # 210
print(units_sent(40))  # 820
```

Going from 20 turns to 40 doubles the length of the task but raises the input sent from 210 units to 820, close to four times as much. Real turns vary in size, yet the pattern holds: task cost rises with roughly the square of the turn count.

Now turn on prompt caching. The agent still sends 820 units, because caching leaves the resending in place. What changes is the price. Any content that is already in the cache is billed at the cache-read rate, a small fraction of the base input price. Under ideal hits in this example, each request finds the earlier conversation cached and brings one new unit, so 40 units are new and 780 are eligible for the cheaper rate.

Converting those units to dollars requires the cache-read rate of the model that the agent calls. That rate differs from one model to another, so look it up on the Pricing page for the model in use rather than borrowing a figure quoted for a different one.